**Starting and shutting down the Zoom Video SDK on Linux**

To bring up the Zoom Video SDK in a C++ Linux program and later tear it down, a developer uses one pair of lifecycle calls, and both report their result as `ZoomVideoSDKErrors`. Startup passes a `ZoomVideoSDKInitParams` reference to `initialize(...)`, while teardown is a call to `cleanup()` with no parameters. These methods belong to `IZoomVideoSDK`, the SDK's main interface, according to the Linux reference shipped with the partner-built Zoom plugin's video-sdk skill.

```cpp
void run(IZoomVideoSDK* sdk, ZoomVideoSDKInitParams& params) {
    ZoomVideoSDKErrors initResult = sdk->initialize(params);
    ZoomVideoSDKErrors cleanupResult = sdk->cleanup();
}
```